**`client.beta.vaults.credentials` and its parent namespace**

`client.beta.vaults.credentials` manages the individual secrets stored in Claude Managed Agents (beta) vaults, in both the Python and TypeScript SDKs. Its parent, `client.beta.vaults`, manages the vaults themselves, the stores of Anthropic-managed credentials. Each namespace offers `create`, `retrieve`, `update`, `list`, `delete` and `archive`. The Go SDK places vaults under `client.Beta.Vaults`, where `New` creates and `Get` retrieves.

```
Python / TypeScript
client.beta.vaults.create
client.beta.vaults.credentials.create

Go
client.Beta.Vaults.New
```